# Changing tools mid-conversation without losing preserved thinking

On the Claude API, a `thinking` block carries a `signature` that records the conversation that came before it. When the block is replayed on a model with preserved thinking, the API runs a *prefix check*, which confirms that the earlier conversation is unchanged. An agent whose tool set evolves therefore needs a way to change tools while leaving the past alone.

The beta `inline-tools-2026-09-15` provides tool changes *by value*. The `tools` array stays exactly as the first request sent it, on every request. Each later change is one `role: "system"` message appended to the history. Because nothing already sent moves, earlier thinking keeps verifying.

Two block types do the work:

- A `tool_addition` block defines a tool. Its `tool` is `{"type": "tool_definition", "definition": {...}}`, and `definition` holds the full `tools` entry: name, description and `input_schema`.
- A `tool_removal` block withdraws a tool by reference.

An addition can introduce a new tool or redefine one under its existing name after the description or schema has changed. When the definition differs, it replaces the tool from that message on. When it is identical, nothing changes, which makes it safe to resend on a retry.

Once sent, a definition message is part of the history. Rewording or deleting it counts as an edit, exactly as changing any other earlier message would. A correction goes in a new appended message.

The same header also covers tool changes by reference, where a message points to a tool instead of carrying its definition, so `mid-conversation-tool-changes-2026-07-01` is not needed beside it. Both betas share their placement rules, including the rule that no tool change may directly follow a paused assistant turn.